`number-management.md`, the Number Management reference in the Zoom plugin for Claude, is meant for endpoint discovery and inventory. Its HTTP methods and paths are generated from the `paths` object of the official Zoom API Hub document. The file also draws a line around the `../examples/` folder: that folder is for orchestration patterns and should not be treated as canonical for path names.